**Writing a generic event handler. For `auto` calls, do I have to dig into `evaluation` to get the real outcome, or is the outer field enough?**

The outer field is enough for the outcome. On a Claude Managed Agents tool-use event evaluated under the `auto` permission policy, the nested `evaluation.evaluated_permission.type` always equals the event's top-level `evaluated_permission`. In this fragment both read `deny`:

```json
"evaluated_permission": "deny",
"evaluation": {
  "type": "auto",
  "evaluated_permission": { "type": "deny", "reason_code": "high_risk" }
}
```

The shapes differ: the top-level field is a string (`"allow"`, `"ask"` or `"deny"`), while the nested one is an object. Open the nested object when you want the `reason_code`, which `auto` adds for `ask` and `deny` outcomes. You need no logic to reconcile the two values.